**How long does a Microsoft Entra ID token last with Claude in Microsoft Foundry? I figured I could store one in a secrets file like an API key.**

That approach will break quickly, since these access tokens typically expire after 1 hour. Whenever a request comes back with `401 Unauthorized`, rule out an expired or invalid token. The Python SDK's `AnthropicFoundry` client accepts a token provider, so no token string has to be saved in a file:

```python
from anthropic import AnthropicFoundry
from azure.identity import DefaultAzureCredential, get_bearer_token_provider

token_provider = get_bearer_token_provider(
    DefaultAzureCredential(), "https://ai.azure.com/.default"
)

client = AnthropicFoundry(
    resource="example-resource",
    azure_ad_token_provider=token_provider,
)
```

For direct HTTP requests, obtain a current token from Entra ID and send it as `Authorization: Bearer {TOKEN}`.